Thinking can't be disabled on Claude Sonnet 5.6, but it can be reduced to the point where the model may skip it on simpler requests. With that reduction, the model also does less checking of its own work. This behavior belongs to the `low` effort level, requested in the Python SDK with `output_config={"effort": "low"}`, and Messages API code that used to run with no thinking should begin its migration there.